# Troubleshooting: Misreading Draft, In-Review and Dormant on an MCP SEP

These entries cover confusion about three statuses that a Specification Enhancement Proposal (SEP) can hold. SEPs are the primary mechanism for proposing major changes to the Model Context Protocol (MCP).

## "My SEP was closed and shows Dormant. Was it turned down?"

That is not what the label says. Dormant is the status of a SEP that has no sponsor and has been closed after 6 months. Its definition rests on the absent sponsor and the elapsed time. Rejection by the Core Maintainers has its own status, Rejected.

## "I assumed Draft means nobody is attached to the proposal yet."

A Draft SEP does have a sponsor. The status covers a sponsored proposal that is undergoing informal review. Sponsorship is the clearest contrast between Draft and Dormant: the first is defined as having a sponsor, and the second as lacking one.

## "The SEP is in Draft and people are reviewing it. Shouldn't it say In-Review?"

Review activity is consistent with Draft, because informal review is part of what that status means. In-Review is reserved for a proposal that is ready for formal review, and the reviewers it names are the Core Maintainers.

## "It says In-Review, so has it been approved?"

No. In-Review signals readiness for the Core Maintainers' formal review and does not report an outcome. Acceptance is shown by a different status, Accepted.